# Questions and answers: approval prompts in Claude Code 2.1.335

Claude Code 2.1.335, dated December 3, 2026, changed when some approvals are requested and how long they last.

**How long does a computer use approval last?**
The release set approvals to end after 2 hours without computer use. For the clipboard and system shortcuts, that idle period is 30 minutes.

**Can steady activity keep an approval alive indefinitely?**
No. An approval always ends 24 hours after it was given. One granted at 9:00 on Monday is over by 9:00 on Tuesday even if computer use never paused.

**Why did a warning dialog appear when I enabled computer use on my Mac?**
Switching on computer use in `/mcp` on macOS began asking first, in a dialog that shows its warnings. A colleague who had it on before the change is not asked.

**Why is an action refused on macOS after the update?**
One possible cause is that computer use on macOS was updated to newer safety rules. More actions are refused under them, and more apps have less access.

**My organization enabled a plugin and I saw no approval dialog. Is that expected?**
Yes. The managed settings approval dialog stopped showing in cases where an organization only enables a plugin.

**How do I see which plugins my organization requires?**
Run `claude plugin list --json` and look for `requiredByOrganization`, a field that 2.1.335 added for such plugins.